Claude Design is a good fit for internal tools, including admin panels and moderation queues. The reason is that people can click through the prototype and find out whether the steps work before anyone polishes the screens. A typical request asks for an admin panel for user accounts with a searchable table, filters for plan type and status, and a detail drawer that shows account history and allows permission changes.